dd-meeting-prep is a skill in the private-equity vertical plugin of Anthropic's GitHub repository anthropics/financial-services, defined in the file `plugins/vertical-plugins/private-equity/skills/dd-meeting-prep/SKILL.md`. It prepares a user for due diligence meetings, and its description names four kinds: management presentations, expert network calls, customer references and advisor sessions. For such a meeting it generates targeted question lists, benchmarks to reference and red flags to probe.

```
name: dd-meeting-prep
```